Finance at a concert ticketing platform wants to know what each automatically sorted support message costs, and the developer has been guessing from character counts. The Claude API removes the guess: the response carries usage statistics in `message.usage`, which record how many input tokens and output tokens that call consumed.

Using the Python SDK with Claude Haiku 5.5:

```python
message = client.messages.create(
    model="claude-haiku-5-5",
    max_tokens=2048,
    output_config={"effort": "low"},
    messages=[{"role": "user", "content": classification_prompt}],
)
usage = message.usage
```

A ticket routing evaluation function hands this value back with its other results, in `return summary, intent, correct, usage`, where `correct` says whether the predicted intent matched the known one. Cost per classification is then calculated from the token counts. That figure can be set against a threshold, for example a 50 percent average reduction from the current routing method across 100 tests.